A Zoom Video SDK MVP (minimum viable product) has three required parts according to the Video SDK runbook in the partner-built Zoom plugin of Anthropic's `knowledge-work-plugins` repository. It needs a Video SDK JWT (JSON Web Token), a call that joins by topic, and the media stream lifecycle. The runbook writes the join call as `client.join(topic, ...)`.